**Checklist: trimming unused access from a Claude Tag Bundle**

Work through these points before you prune a Bundle with the Claude Tag API, which is in beta and limited to Claude Enterprise organizations. A Bundle's access consists of repositories, plugins, credentials, and domain entries.

**1. Find out whether you could undo the cleanup.** Some Claude organizations have restricted changes, which means that they can't add any of those four kinds of item. If yours is one, treat each removal as possibly permanent.

**2. Send removals without additions.** Repository and plugin updates replace a list. For a restricted organization, one new entry in that list causes the entire request to be refused, and the entries that you dropped remain in the Bundle.

**3. Choose between editing and deleting a credential or domain entry.** An update looks like the gentler option, but the restrictions handle it exactly like an add, even when the new value grants less or blocks access. They don't stop a delete, with one exception: an organization that uses a customer-managed encryption key (CMEK) can get a `403`.

**4. Don't let a long plugin list stop you.** The `400` `plugin_limit_exceeded` error needs two things together: the request adds a plugin, and it holds over 200 distinct IDs. Cutting a list of 230 down to 215 adds nothing, so the limit isn't triggered.

**5. Consider the way back for long lists.** After that cut, returning a removed plugin counts as adding one. A request with 216 distinct IDs would be refused, so the list would have to come down to 200 or fewer in that request.